Reading slide text, building thumbnail grids, deleting unreferenced files and validating a deck are jobs handled by four scripts in Anthropic's pptx skill (anthropics/skills): slide_text, thumbnail, clean and validate. The skill's dependency list groups these scripts with a set of Python packages that come from pip. That set consists of `python-pptx`, `Pillow`, `defusedxml` and `lxml`.